**Mixing local tools with MCP server tools in one agent**

A developer who wants one agent to use both a local tool and the tools of an MCP server does not have to choose between them. An instance such as `ThinkTool()` goes into one list and the server description goes into another:

```python
from agents.agent import Agent
from agents.tools.think import ThinkTool

agent = Agent(
    name="MyAgent",
    system="You are a helpful assistant.",
    tools=[ThinkTool()],
    mcp_servers=[
        {"type": "stdio", "command": "python", "args": ["-m", "mcp_server"]},
    ]
)
```

Those two lists, `tools` for local tools and `mcp_servers` for servers, are arguments of the `Agent` class in the `agents` project of anthropics/claude-quickstarts.